**Q: Why does Anthropic's close-month skill insist on closing the books before forecasting? Seems like you could just run the forecast whenever.**

The close-month skill in the small-business plugin argues that a forecast run on raw books inherits every miscoded expense and every unmatched settlement. Running it after the close makes the payment-timing history real and the fixed-cost floor right. The skill also tells Claude to state this reason in its output, and it says one line is enough. Its sample wording is:

> "This forecast is built on April's closed books, so the collection timing and cost floor reflect reconciled numbers — not the raw register."

The skill calls this ordering "the entire reason this is a chain."